**How to get the Sentry autofix server through startup**

The Sentry autofix quickstart (`managed-agents/sentry-autofix` in anthropics/claude-quickstarts) is a Node server that starts one Claude Managed Agents session for each new Sentry issue. Four setup problems can stop it before it handles its first issue.

1. **Check the vault file.** A vault holds the credential that sessions use to reach the Sentry MCP server. If `ant apply` cannot tell what kind of resource `vault.yaml` is, either the `type: vault` line is gone or the `ant` CLI is older than 1.34. Put the line back, or upgrade `ant`.

2. **Run the setup script.** When startup reports that `claude-lock.json` is missing or has no agent, the script never ran in this directory, or someone deleted the lockfile. Run it:

   ```bash
   ./agents/setup.sh
   ```

   If the earlier resources still exist, `ant apply` would create new ones, so archive the old ones in the Console.

3. **Sign in to Sentry.** An exit with "no Sentry credential" means the login command was never run, or was run against another vault. Running it again replaces the old credential:

   ```bash
   npm run sentry-login
   ```

   A pasted API token is no substitute. The hosted Sentry MCP server takes user tokens only as `Authorization: Sentry-Bearer`, and a `static_bearer` vault credential sends `Bearer`, so the token is rejected. Keep the OAuth login and leave the credential type as it is.

4. **Protect the base branch.** The server exits with "is not protected" or "classic branch protection rule but no ruleset" when no active GitHub ruleset requires a pull request for `GITHUB_BASE_BRANCH`. A classic branch protection rule does not satisfy the check, and neither does a ruleset in Evaluate mode. Set the ruleset's enforcement to Active.